**Q: I have a git hook that picked up Claude Code's API key from the environment whenever Claude Code ran git internally. After an update the key is gone. Bug?**

It's a deliberate change. In version 2.1.323 (November 12, 2026), Claude Code changed its own ripgrep, the search tool it runs itself, and most of its internal git commands to run without most of its sign-in tokens and API keys. As a result, a git credential helper or hook that runs under such a git command no longer finds them. Note the two qualifiers: the change covered most internal git commands and most of the tokens and keys, not every one of each.